**Q: I figured the encryption-key limitation only hit `strict` tools. Can an org with customer-managed keys fall back on JSON outputs for Claude Mythos 5.2?**

No, the limitation is wider than that. Structured outputs is the umbrella for two features, strict tool use (`strict: true`) and JSON outputs. In an organization with customer-managed encryption keys, structured outputs aren't available for Claude Mythos 5.2 or Claude Fable 5.2, and that removes both features.

The workable pattern in such an organization is to define tools without `strict` and do the schema check in your own code: when the model returns tool input, validate it before acting on it. On Claude Fable 5.2, keep `tool_choice` at `{"type": "auto"}` too, since forcing a tool call returns a 400 `invalid_request_error`.